**Code or environment variable for Anthropic SDK tracing settings**

Whether an Anthropic SDK tracing setting can be changed from the environment depends on the setting. Including prompts and responses in spans, changing each span's content limit, stopping trace context and baggage headers, and switching spans off can all be done in code or with an `ANTHROPIC_OPEN_TELEMETRY*` environment variable. Linking calls into a conversation and choosing the provider that receives spans happen in code, through `conversation_id` and `tracer_provider`. Together these six make up the SDK's OpenTelemetry options, which govern span contents and destination.